**Do new workspaces need their own rate limits?**

*We're making a sandbox workspace in the Claude Console, and I thought every workspace had to have limits configured before it was usable. I'd also like the sandbox throttled below production. What's the deal?*

No configuration is required. Claude API rate limits are set for the organization, and a workspace, which partitions API keys, spend limits, rate limits and usage reporting inside that organization, inherits those values.

For your sandbox, an admin can cap the workspace lower than the organization's limits in the Claude Console. To check afterward which values were overridden, call the Admin API with `client.beta.organization.workspaces.rate_limits.list(workspace.id)` in the Python SDK. It returns only the overridden values, and anything not listed still follows the organization's limits.